The Container in Claude Managed Agents is an isolated compute instance that serves as the tool execution workspace. Bash commands, file operations and code run there. It does not host the agent loop, meaning the cycle of Claude and its tool calls. That loop runs on Anthropic's orchestration layer, which acts on the container by issuing tool calls to it.